**Four common questions about request settings in the Claude API C# SDK**

*Why doesn't `MessageCreateParams` accept an `Effort` property?*

Anthropic's official C# SDK places effort one level down, inside `OutputConfig`. It is not a top-level property of the request. The enum member is assigned as is, because the wrapper type `ApiEnum<string, Effort>` converts implicitly from the `Effort` enum:

```csharp
OutputConfig = new OutputConfig { Effort = Effort.High },
```

*Which effort levels can be chosen?*

The enum offers four: `Effort.Low`, `Effort.Medium`, `Effort.High` and `Effort.Max`. For control over the balance between cost and quality, pair the level with adaptive thinking by adding `Thinking = new ThinkingConfigAdaptive()` to the same request.

*Is fast mode nested in the same way?*

No. Fast mode is turned on by `Speed = Speed.Fast`, which sits directly on `MessageCreateParams`, and the call goes through the non-beta `client.Messages.Create` method. Here `client` is an `AnthropicClient`, and the types come from `Anthropic.Models.Messages`:

```csharp
var response = await client.Messages.Create(new MessageCreateParams {
    Model = "claude-opus-5-5", MaxTokens = 4096,
    Speed = Speed.Fast,
    Messages = [new UserMessageParam { Content = "Name three sorting algorithms." }],
});
```

*What can be assigned to `System`?*

The property has the type `MessageCreateParamsSystem?`, a union that holds either a `string` or a `List<TextBlockParam>`. A short instruction can be a plain string. For the block form, use the ordinary `TextBlockParam` class, since the SDK has no `SystemTextBlockParam`. Write out `new List<TextBlockParam> { ... }` in full: the implicit conversion works only from that concrete list type, and an array literal won't convert.